Once at the start, again after several user turns, and once at the end: this is the schedule for telling the model whether an orchestration mode (default fan-out to parallel subagents in a Claude API session) is active. The reminders travel as mid-conversation system messages on models and platforms that support them. Anthropic's Python example calls the full opening text `MODE_ENTER`, the closing notice `MODE_EXIT`, and the repeated one-liner `MODE_REFRESH`, with its spacing set as follows:

```python
TURNS_BETWEEN_REFRESHERS = 10
```